After a marketing performance report is delivered, the user is offered four kinds of further help. Claude can turn the results into a slide-ready summary, write a stakeholder email carrying the key takeaways, look more deeply at a specific metric or channel, or build a reporting template for reuse next period. Making this offer is the closing instruction of the performance-report skill in Anthropic's Marketing plugin.